**Why doesn't my own token tally line up with Claude's pacing? By my math the task budget should be long gone, yet `claude-opus-5-6` is still working.**

Your tally and Claude's countdown may be measuring different things. In the Claude API's task budgets beta (header `task-budgets-2026-03-13`), the countdown reflects tokens Claude has processed in the current agentic loop. Tokens that your client resends between requests are not what it reflects.

A client that sends the full conversation history on every follow-up request transmits the same messages repeatedly, so its client-side count might differ from the budget Claude is tracking. Rather than trying to mirror the countdown in your code, set a generous `total` in `task_budget` and let the model regulate itself against the figure it receives.